`creating-financial-models`, the financial modeling skill in Anthropic's claude-cookbooks repository, sets out five modeling standards among the best practices it applies. Models have consistent formatting and structure, and their assumptions are documented clearly. Inputs, calculations and outputs are kept separate. The remaining two standards are error checking and validation, and version control with change tracking.